**Java and C# services here. I expected the deleted Claude Tag credential's ID field to be spelled identically across SDKs. Is it?**

The spelling varies by language. When you delete a Bundle credential (a stored secret that lets Claude call an outside service from Slack) with the Claude Tag API, the response carries the deleted credential's ID under these names:

| Where | Field name |
| --- | --- |
| Delete response, Python SDK | `bundle_credential_id` |
| Java | `bundleCredentialId` |
| PHP | `bundleCredentialID` |
| C# and Go | `BundleCredentialID` |

Your Java service therefore uses `bundleCredentialId`, ending in `Id`, and your C# service uses `BundleCredentialID`, with a capital `B` and `ID`. PHP differs from Java only in the final letter's case. The Claude Tag API is in beta and available to Claude Enterprise organizations only.